Adding an emoji to a connected folder's name on a Mac can cost a Claude cloud session its access without any question appearing. Symbols, many spaces, or great length in either the previous or the current location have the same result. So does a move into a protected folder or into one the organization disallows, and so does having made the connection via a symbolic link. Claude Desktop's renamed-folder prompt, otherwise available on macOS 14 or later, stays away in these cases, and reconnecting from the new location is the fix.